Three details describe a repository when the Claude API lists a Managed Agents session's resources: its address, its mount location and its checkout. The documented example gives the address in `url` as `https://github.com/example-org/example-repo`, the location in `mount_path` as `/workspace/example-repo`, and the checkout as `{"name": "main", "type": "branch"}` in `checkout`. The entry with these fields has `"type": "github_repository"` and comes from the beta List Session Resources endpoint.